**Early in a session we compacted on a model without preserved thinking. Is all thinking Claude produces from now on tainted by that?**

It isn't. In Claude API compaction (beta, `compact-2026-09-04`), a compaction that ran before a thinking block existed doesn't count against that block. Thinking generated once a compaction block is in place is bound to that compaction block.

So if you continue on a model with preserved thinking, such as claude-haiku-5-5, the new thinking stays valid through later compactions, provided those meet the conditions. Each later compaction must run on a model with preserved thinking, the turns you keep must directly follow the summarized messages and be sent unchanged, and `system` and `tools` must stay the same. Only compactions since the thinking block was produced are counted.